**Q: Does the document server in Claude Academy's MCP course need a database, or real PDF and Word files on disk? I see names like report.pdf.**

Neither is needed. The example document management server in "Introduction to Model Context Protocol" keeps every document in memory, in a plain Python dictionary. Each key is a document ID, and each value is that document's content. Two of the six entries look like this:

```python
docs = {
    "report.pdf": "The report details the state of a 20m condenser tower.",
    "plan.md": "The plan outlines the steps for the project's implementation.",
}
```

So `report.pdf` is simply a key pointing to a string. The server exposes two tools that work on this dictionary: `read_doc_contents`, which returns a document's content, and `edit_document`, which replaces one string in a document with another.